# Design note: handling `sampling/createMessage` in an MCP client

**Scope.** This note covers a Model Context Protocol (MCP) client that receives sampling requests under protocol version 2026-07-28. A sampling request is a `CreateMessageRequest`: an MCP server sends `method: "sampling/createMessage"` with a mandatory `params` object (`CreateMessageRequestParams`), and the client runs an LLM for it. SEP-2577 deprecates the feature as of this version, and it remains in the specification for twelve months or more.

**Approval comes first.** The client should notify the user before any sampling begins. The aim is a human in the loop: the user gets to inspect what the server sent and then approve or decline it. Our handler therefore shows the request and waits for the user's decision before calling a model.

**System prompt.** A server may supply `systemPrompt`, the system prompt that it wants applied. The client is not bound by it and MAY modify or omit it, so the handler may edit or drop this value when it builds the model call.

**Context from servers.** The optional `includeContext` field is a request to add context from one or more MCP servers, including the calling server, to the prompt. It takes `"none"`, `"thisServer"` or `"allServers"`, and an absent field means `"none"`. The client MAY ignore the request. The two values other than `"none"` are deprecated as of protocol version 2025-11-25 (SEP-2596).

**Provider metadata.** `metadata` is an optional JSON object meant to pass through to the LLM provider. Its format depends on the provider, so the handler forwards it without assuming one fixed set of keys.